**Sometimes Claude addresses another Claude Code session by name only, and sometimes there's an extra short ID. What decides that?**

It depends on how many live sessions answer to the name. When exactly one does, Claude Code delivers the cross-session message on the name alone. Claude switches to identifiers in two situations: several sessions share the name, or Claude Code couldn't check every place your sessions run. In those cases Claude adds a short identifier to each row of its listing and puts that identifier in the address. A session's name is the one you set with `/rename` or `--name`, or the one Claude Code chose when you set none.